**Pull request review: first hand-adapted shopping agent for a furniture shop**

*Background.* The author forked Claude for commerce, the open-source blueprint for commerce agents on Claude, and chose to adapt it manually instead of using its Claude Code plugin. Manual adaptation has three parts: implement the shopping or merchant backend interface over your services, switch off absent systems with the configuration flags, and set the brand name, assistant name, and voice. The backend interface is the single layer through which an agent reaches the shop's systems.

**Comment 1: scope is larger than a pilot needs.** The branch holds half-finished implementations for cart, orders, and fulfillment, and the launch is waiting on them. For a pilot, search and product details are sufficient, and everything else can be a stub. Finish those two and defer the others.

**Comment 2: do not delete tools by hand.** For a system the shop lacks altogether, the branch removes tool definitions and edits the prompt line by line. Use the configuration flag instead. Switching a system off makes both its tools and its prompt lines drop out of the agent.

**Comment 3: sofas come in several fabrics and sizes.** The product details code ignores this. The repository's backend guide covers products with options, so follow it here. The same guide walks through identity and credentials, ordered flows, and checkout hand-off, which will matter once the cart stub is replaced. Remember that no method on the shopping interface places an order or moves money; the customer confirms checkout in the shop's app.

**Comment 4: branding is missing.** Brand name, assistant name, and voice are still unset. Add them before merging.

*Verdict:* changes requested.